Kwame wrote a setup script that runs before each Claude Code cloud session on his team's servers. Its last line calls Claude Code as an ordinary command through an install path he typed in, and he assumed that the script runs only when a session is first created.

Both points need correcting. In Claude Code self-hosted environments (public beta, Team and Enterprise plans), such a script is a wrapper, and the runner process launches it in place of the Claude Code binary every time it starts a session. That includes a session that resumes or is requeued, so Kwame's setup steps can run more than once for the same session.

The final line should be:

```bash
exec "$CLAUDE_RUNNER_CLAUDE_BIN" "$@"
```

`CLAUDE_RUNNER_CLAUDE_BIN` holds the absolute path to the runner's own Claude Code binary, which removes the hardcoded path. Using `exec` lets signals and exit codes propagate correctly.